"Session's organization" means the organization that runs a session in Claude Managed Agents (beta). Its **Organization ID** appears in the Claude Console under Organization settings, and it is the reference value for classifying keys used in `limited` sandboxes. A key whose owner has a different ID is another organization's key, unless that owner is one of your trusted organizations (those whose credentials you allow in your sandboxes). Claude Code routine tokens get no such exception: one from a trusted organization still counts as another organization's key.